Analysts at a market research agency keep asking Yusuf which model their session is on. He has been answering in chat, and would prefer a short line they see while typing in Claude Desktop on 3P (third-party mode).

The `sessionStatusLine` key ("Status line", since version 4.4212.0) does that. It is an object, off unless set, that names a program. Claude runs the program on the user's device, as the signed-in user, and shows the first line it prints above the message box.

```json
{ "sessionStatusLine": { "command": "/opt/agency/statusline" } }
```

The program runs when a session opens, when a turn ends or its result arrives, when the app regains focus, and when the model changes. That last trigger keeps Yusuf's line current. Users must not be able to change the file, and a value delivered by a bootstrap server may need the user's approval first.